`passWord` and `password` are two spellings of the meeting password parameter in the Zoom Meeting SDK for Web, and each belongs to a different view. The zoom-meeting-sdk-web skill of the partner-built Zoom plugin for Claude puts this first among its key gotchas. Client View, the full-page option, uses `passWord` with a capital W. Component View, the embeddable option, uses the all-lowercase `password`, as in its join call:

```ts
await client.join({ signature, sdkKey, meetingNumber, userName, password });
```